`mcp-proxy.anthropic.com` is not used by sessions in a Claude Code self-hosted environment, so it needs no allowlist entry for runner or session traffic. When connector delivery is enabled for the organization, its claude.ai connectors reach sessions through `api.anthropic.com`. Self-hosted environments run cloud sessions on runners that you deploy inside your network, and they are in public beta on Team and Enterprise plans.